**I call Claude on Amazon Bedrock directly with both `InvokeModel` and `Converse`. Can I put the user profile ID in the same spot for each?**

The field name is the same, `user_profile_id`, but its position differs. For `InvokeModel`, it belongs at the top level of the body:

```json
{"user_profile_id": "uprof_011CZkZCu8hGbp5mYRQgUmz9"}
```

`Converse` expects it nested in the body's `additionalModelRequestFields` object:

```json
{"additionalModelRequestFields": {"user_profile_id": "uprof_011CZkZCu8hGbp5mYRQgUmz9"}}
```

Both fragments omit the rest of the request. The ID attributes the call to an end customer, and both operations support it on `bedrock-runtime`, streaming included. Moving it to the `anthropic-user-profile-id` header won't work, since Amazon Bedrock doesn't read that header. Omit the ID for Claude Opus 4.1, where it can cause a `400`.